**I send a date like 2026-07-01 to the Claude Code usage report, so I figured `date` in the response comes back in the same format. My string comparison never matches. Why?**

The request and the response use different formats. On the beta endpoint `GET /v1/organizations/usage_report/claude_code`, the `starting_at` query parameter is a plain UTC date in YYYY-MM-DD form, and it selects a single day. The `date` field on each returned record is an RFC 3339 timestamp at midnight UTC:

```json
"date": "2025-08-08T00:00:00Z"
```

That value marks the UTC day the metrics cover, and the matching request parameter would be `starting_at=2025-08-08`. Parse `date` as a timestamp, or compare only its date portion. The full timestamp also doesn't fit the pattern for `starting_at`, which is `^\d{4}-\d{2}-\d{2}$`.